A doctoral student named Tobias keeps a sticky note of the times Claude cuts him off, trying to work out the pattern. His lab mate pays for Ultra and never seems to hit the short interruptions he does.

The pattern comes from how Claude's paid plans set their included usage limits. Most paid plans have two: a session limit that resets every five hours and a weekly limit that resets once a week. The Ultra plan has a weekly limit, and verified Ultra accounts don't have a five-hour limit, which would explain his lab mate's experience if her account is verified. Max and Ultra plans also carry a separate weekly limit for Fable, and it resets once a week too. If Tobias wants to keep working past any of these limits, usage credits let him continue at pay-as-you-go, standard API rates.